A tunnel that holds a leftover certificate authority (CA) has less room than its operator may expect. An MCP tunnel in Claude Enterprise allows 2 CAs, and every CA certificate that isn't revoked counts, expired ones included. At that maximum, claude.ai shows "Limit of 2 certificates reached", or setup fails. Revoking the CA that is unused takes it out of the count. Running setup again is the other available repair, and both actions fall under the reference topic called Setup repairs.